The chronology skill in Anthropic's claude-for-legal litigation-legal plugin sets a discipline for its top significance tag, 🔴 Key. It warns that "a chronology of 300 entries with 300 🔴 tags has no tags." Claude is therefore told to reserve 🔴 for events that would genuinely move a factfinder. Where there is doubt about whether an event reaches that level, the instruction is to use 🟡, the Relevant tag for context, pattern evidence and support for secondary arguments.